A new business development hire is told to rank a batch of inbound leads by how well they match the customers the company sells to. One lead has an impressive-sounding company name, and he is tempted to put it at the top.

List Mode in the Common Room plugin's prospect skill gives Claude a stricter method. Each row's fit is scored as Strong, Possible, Poor or Unknown. The yardstick is either the ICP from the company context, meaning who the user's company sells to, or the seller's own criteria. For every score, Claude names the one or two fields that decided it, so the hire can check the reasoning. The skill also says never to score from a company name alone, so the impressive name by itself earns that lead no rating.